**My assumption is that the litigation-legal plugin wants every demand letter escalated into a full matter, to be safe. Is that how it thinks about them?**

No. The demand-received skill in the litigation-legal plugin of Anthropic's claude-for-legal repository starts from a different premise. It calls inbound demand letters "the bread and butter of an in-house litigation practice" and holds that only a small fraction need escalation. Most, in the skill's view, can be handled with a structured response or a holding letter, which is a short acknowledgment that buys time to investigate. The failure mode that the skill names is treating all demand letters alike, so it triages each letter, cross-checks the portfolio and produces options.